**`/contact_center/agent_routing_profiles`**

`/contact_center/agent_routing_profiles` is the Zoom Contact Center API path for listing agent routing profiles with GET and creating one with POST. Adding `{agentRoutingProfileId}` targets a single profile, which can be read, updated or deleted. The read operation is `getAgentRoutingProfile`. The partner-built Zoom plugin in anthropics/knowledge-work-plugins lists five calls:

```
GET    /contact_center/agent_routing_profiles
POST   /contact_center/agent_routing_profiles
GET    /contact_center/agent_routing_profiles/{agentRoutingProfileId}
PATCH  /contact_center/agent_routing_profiles/{agentRoutingProfileId}
DELETE /contact_center/agent_routing_profiles/{agentRoutingProfileId}
```